An alert keeps firing in the monitoring script for a board-game rules explainer. The script counts the numbers in each Claude model name, expects two, and reports `claude-opus-5` as "possibly truncated" while letting `claude-opus-4-7` pass.

Both names are complete Claude API model IDs. The Claude 4.6 generation introduced a dateless format:

```text
claude-{name}-{major}[-{minor}]
```

The square brackets mark a segment that is present in some IDs and absent in others. Claude Opus 4.7 has a minor version, so its ID is `claude-opus-4-7`. Major-version releases leave that segment out: Claude Opus 5 is `claude-opus-5` and Claude Sonnet 5 is `claude-sonnet-5`.

The fix is to accept one or two numbers after the name for models from the 4.6 generation onward. Earlier models follow a separate pattern ending in a snapshot date, as in `claude-haiku-4-5-20251001`, and need their own rule.